**I've run plenty of pipelines where the QC gets bolted on at the end. How can I tell whether the checks in a Binder Gauntlet session actually influenced which designs were kept?**

Look at the "set aside" section of the validation dossier, which records rejected candidates and the reasons. According to the Binder Gauntlet guide in Anthropic's anthropics/life-sciences repository, that section has entries in a good run, because the checks steered the work. The report should say that Claude dropped or redesigned some candidates mid-run and why. The guide names four such causes: an interface liability, a hydrophobic free face, a self-association hit and a failed monomer refold. If Claude wrote the dossier only after the final pick, the guide expects the dossier to say that too.